`messages` must be a non-empty array in a Claude API request. It is one of three required parameters, together with `model`, which must be a valid model ID, and `max_tokens`, which must be a positive integer. The API returns 400 `invalid_request_error` if any of the three is missing, if `messages` is empty, if a parameter has the wrong type (for example a string where an integer is expected), or if the body is malformed JSON.